**I treat every 401 as a bad credential on our side. Is that safe for a Linked billing app that's still being tested?**

Not entirely. In Linked billing, a Claude Platform OAuth beta feature, removing a test user ends every connection to your app that the person approved, and that can surface as either of two errors:

- `user_profile_billing_not_authorized` refuses new requests that bill the affected organization.
- `401 authentication_error` can come back instead when a request uses the ended connection's access token.

So a 401 may simply mean that the connection behind the token has ended. When either error appears shortly after someone edited the **Test users** list in the Claude Console, check for a removal. New requests billing the organization typically stop within about 10 seconds of it.